Anthropic's guide "How to prepare for AI-driven code modernization projects" notes that older systems often have thin test coverage, flaky tests, and little telemetry. It treats identifying these gaps as part of defining the certificate, the set of conditions every modernization change must meet. If a strong certificate will be difficult to support, the guide recommends using Claude to build the missing evidence, for example by standing up a prod-parallel setup, building a replay harness, or writing more tests.